**Quarterly access review: do I really have to go through all 60 groups?**

*Claude Enterprise, Admin API. Only a few of them grant anything I'd worry about.*

Narrow the list with `role_ids`. List the groups, note each one's `id`, `name`, and `role_ids`, and keep those that carry sensitive roles. For each of those, page through the members (scope `read:rbac_groups`) and compare the emails with your identity provider's roster:

```
GET /v1/organizations/rbac_groups/{rbac_group_id}/members
```

Remove anyone who no longer belongs (scope `write:rbac_groups`):

```
DELETE /v1/organizations/rbac_groups/{rbac_group_id}/members/{user_id}
```

There is one exception. A `scim` group is provisioned by your identity provider, which owns its membership, so make that removal in the identity provider.